**One complete request for a `pptx` deck**

*Could someone paste a whole working call? I keep finding fragments. Go, Claude, and I want three slides out of it.*

Here is the full request with the Anthropic Go SDK. It loads Anthropic's `pptx` Agent Skill into the container, declares the code execution tool that skills require, and asks `claude-opus-5-6` for the presentation:

```go
skills := []anthropic.SkillParams{
    {Type: anthropic.SkillParamsTypeAnthropic, SkillID: "pptx", Version: anthropic.String("latest")},
}

response, err := client.Messages.New(ctx, anthropic.MessageNewParams{
    Model:     "claude-opus-5-6",
    MaxTokens: 16000,
    Container: anthropic.MessageCreateParamsContainerUnion{
        OfContainers: &anthropic.ContainerParams{Skills: skills},
    },
    Tools: []anthropic.ToolUnionParam{
        {OfCodeExecutionTool20260521: &anthropic.CodeExecutionTool20260521Param{}},
    },
    Messages: []anthropic.MessageParam{
        anthropic.NewUserMessage(anthropic.NewTextBlock("Create a 3-slide presentation on X")),
    },
})
if err != nil {
    log.Fatal(err)
}
```

Swap X for your topic. This uses the regular, non-beta client. Generated files are listed by `FileID` in the code execution result blocks and fetched with `client.Files.Download`.